**Printing a Slack workspace's Claude Tag instructions**

Suppose a Python script must show the `instructions` setting that Claude Tag holds for a Slack workspace. It first needs the workspace's `slws_` ID, obtained by filtering List Slack Workspaces with `slack_workspace_id`, and then makes this call:

```python
client = anthropic.Anthropic()

workspace = client.beta.organization.claude_tag.slack_workspaces.retrieve(
    "slws_011CZkZnWa7xPc3uJfZe5LgT"
)

print(workspace.settings.instructions)
```

That `retrieve` method on `slack_workspaces` is the Python form of a request in the beta, Enterprise-only Claude Tag API named Get Slack Workspace.